**Autocomplete has nothing for this URL**

A tabletop-RPG companion app narrates encounters with `claude-opus-5-6` through the Anthropic TypeScript SDK. Its developer needs to reach an API address outside the documented set, and nothing in the editor's suggestions matches. She starts sketching a small request helper with its own retry loop.

The SDK's types cover the documented API, but the client can reach undocumented endpoints as well. It exposes `client.get`, `client.post` and methods for other HTTP verbs. The call below passes a path, a request body and query arguments, all with placeholder names:

```typescript
const client = new Anthropic();

await client.post("/some/path", {
  body: { some_prop: "foo" },
  query: { some_query_arg: "bar" }
});
```

Requests made this way respect the options set on the client, retries among them. Her helper and its loop are therefore unnecessary, since the client that already handles the narration can make this call too.